Whether someone begins a slide deck from scratch in Claude or brings an older project over from the standalone Claude Design site at claude.ai/design, the result is the same kind of object. New designs and new design systems made in Claude are also created as that object. Claude calls it an artifact, and every standalone project that moves becomes one.